**Columns for a connection-health dashboard**

An operations analyst named Dayo wants a table showing each customer's stored MCP login, whether it works, and when it was last tested. He needs to know what a test gives back.

The Claude API beta endpoint `mcp_oauth_validate`, which live-probes an MCP OAuth credential in a vault, returns a `BetaManagedAgentsCredentialValidation` object:

```json
{
  "credential_id": "vcrd_011CZkZEMt8gZan2iYPQfSkw",
  "has_refresh_token": true,
  "mcp_probe": null,
  "refresh": null,
  "status": "valid",
  "type": "vault_credential_validation",
  "validated_at": "2026-03-15T10:00:00Z",
  "vault_id": "vlt_011CZkZDLs7fYzm1hXNPeRjv"
}
```

The `type` is `"vault_credential_validation"`. Dayo keys each row on `credential_id` and `vault_id`, shows `status` as the verdict, and fills his "last tested" column from `validated_at`, the date-time when the probe was performed. The boolean `has_refresh_token` says whether a refresh token is configured. The remaining two fields hold detail: `mcp_probe` describes a failed probe step, and `refresh` describes a refresh-token exchange.